**I've built a few compliance integrations and want to narrow Claude session lists to particular employees. Can I filter both the local and remote lists by user?**

Only the remote list supports that. In the Compliance API for Claude Enterprise organizations, the remote session list (`/v1/compliance/apps/sessions/remote`, covering sessions in the cloud) can be filtered to specific users. To do so you first need their user IDs, which you get from the List organization users endpoint.

The local session list (`/v1/compliance/apps/sessions/local`, covering sessions on users' machines) offers no user filter at all. If you simply want sessions across the whole organization, there is no prerequisite step for either list, so you do not need to look up user IDs first.